**Q: Why pull Orion or Addepar for an estate brief if Schwab is already connected?**

A single custodian shows only part of the picture when a household holds assets in several places. In the estate-and-tax-brief skill of Anthropic's Claude for Financial Advisors plugin, the portfolio platform, for example Orion Connect or Addepar, provides consolidated titling (how each account is registered) across held-away and multi-custodian accounts. That goes beyond what any one custodian, such as Schwab, shows. The skill pulls it in Step 4, which gathers what the household's accounts actually show so it can be compared with what the estate plan intends.